**Paid Claude invoices are final**

A paid invoice for a Claude Pro, Max, or Ultra subscription purchased on the web cannot be edited. Once payment is made, there is no way to change the information on the finalized invoice. The limit extends to Anthropic's internal teams as well: they cannot reissue paid invoices, and they cannot modify information on previous invoices.